A cost-anomaly report can be waiting before anyone opens the console. Claude Cowork can check the `Infra/cloud-cost` folder every Monday at 7am, and when a new month's billing export is there, run your custom `/cost-anomalies` skill on it and write the report to that month's folder. This is a scheduled task, which you set up through Scheduled in the sidebar or by asking Claude. For a folder stored on your computer, the Claude desktop app must be open and the machine on and awake.